**I've built against plenty of APIs where enums grow over time. I'm assuming `comments_status` in the Claude Compliance API's security posture response can gain new values too, so I need a fallback. Correct?**

Correct. `comments_status` is a field of `SecurityPostureRetrieveResponse`, the object returned by `GET /v1/compliance/organizations/{organization_id}/security_posture`, and it says whether attestation comments were read. Its values include `"available"`, `"not_enabled"` and `"not_permitted"`, and those three are not the complete list. More values can be added, and the documented fallback is to read any unknown value as `unavailable`. In practice, the default branch of your handling for this field should treat an unrecognized string as `unavailable`.